**Q: So if I go through the whole risk assessment exercise in the Bio-Research plugin, what do I actually walk away with? A long report, a spreadsheet, something else?**

You get a short document. The risk assessment skill in Anthropic's Bio-Research plugin tells Claude to produce a 2-page Risk Assessment Document. Page 1 is the Assumption Analysis Table, which lists and scores the project's assumptions and is followed by a risk profile summary ending in a Green, Yellow or Red light assessment. Page 2 is the Risk Mitigation Plan, which takes the top 3 high-risk assumptions and sets out how to handle them, along with a revised timeline and contingency plans. The first page describes where the risk lies, and the second describes what to do about it.